Searching the web helps a vintage-furniture pricing assistant, but its developer doesn't want it pulling in whole pages by address. A line in the instructions asking it not to feels flimsy.

Tool configuration in Claude Managed Agents (beta, header `anthropic-beta: managed-agents-2026-04-01`) handles this directly. The CreateAgent body has a top-level `tools` array of up to 256 entries. One entry type, `agent_toolset_20260401`, covers a set of named tools: `default_config` sets a default for them, and `configs` adjusts individual tools by name.

```json
"tools": [
  {
    "type": "agent_toolset_20260401",
    "default_config": { "permission_policy": { "type": "auto" } },
    "configs": [
      { "name": "web_fetch", "enabled": false }
    ]
  }
]
```

The default here is the `auto` permission policy, and `web_fetch` is switched off. Should the developer later want searching gone too, the extra entry is `{"name": "web_search", "enabled": false}`.